The Canva plugin for Claude includes six specialized skills, each covering one kind of design task. One edits existing designs, and another resizes designs for social platforms. A third bulk-creates designs from spreadsheet data, which requires a Canva Enterprise plan. The fourth runs brand-kit compliance checks on colors, fonts and logo usage. The fifth gives structured design feedback, and the sixth automatically implements comment feedback left on a design.